**`type` in PHP array and Ruby hash requests**

The `type` key is still required in requests written as PHP arrays or Ruby hashes. The Claude SDKs for API version `2026-10-21` removed single-member enums and gave one-value `type` fields a default on their classes, but array and hash requests do not change. This Ruby call, which sends a beta Managed Agents session event, keeps both of its `type` keys:

```ruby
client.beta.sessions.events.send_(
  session.id,
  events: [{type: "user.message", content: [{type: "text", text: "Hello Claude!"}]}]
)
```